A Microsoft Purview sensitivity label's GUID stays the same when the label is renamed and across locales. For that reason the allow and deny statements in the Claude for Office add-in's `access_policies` setting match labels on the GUID. Admins whose rules are all based on file paths have no need to gather GUIDs. For label-based rules, the identifier type that carries the GUID is `mip_label_guid`.